**Reading the console from top to bottom**

First come the agent's messages, and then a single closing line reports that the turn has ended. A normal run of the async tools tutorial's Python program, which deploys in the background through a Claude Managed Agents (beta) session, has this shape. Look at the bottom of the console for the closing line, which names the stop reason `end_turn`:

```text
Session idle: end_turn
```